**Q: Our CI matrix runs the same compaction tests against both Foundry hosts. Which model rows should I skip on the Azure-hosted side?**

Skip ten rows. These models have on-demand compaction (the Messages API beta that returns a signed `compaction` block summarizing the conversation) on Microsoft Foundry (hosted on Anthropic) but are not listed on Microsoft Foundry (hosted on Azure):

- Claude Fable 5.2, Claude Fable 5.1 and Claude Fable 5
- Claude Mythos 5.2, Claude Mythos 5.1 and Claude Mythos 5
- Claude Opus 5.6, Claude Opus 4.7 and Claude Opus 4.6
- Claude Sonnet 4.6

That removes the whole Fable and Mythos families, three Opus versions and one Sonnet version. Seven of the 17 Anthropic-hosted models remain to test on Azure hosting, and each test request needs the `compact-2026-09-04` beta header.